Developers in Africa, Israel, the Middle East, or South America each have one AWS region for Claude in Amazon Bedrock's Messages API: Cape Town (`af-south-1`), Tel Aviv (`il-central-1`), UAE (`me-central-1`), and São Paulo (`sa-east-1`). No geography-wide inference profile is listed for them, and direct single-region routing ("In-region only") is not listed either. What remains is dynamic routing across all available regions, which is the Global endpoint type.